A backend developer, Noor, streams Claude's replies into a recipe app. Her team already describes the shape of every recipe as a plain JSON schema shared with the mobile clients, and she does not want to rewrite that description in another form just to stream from Python. Her service runs version 0.75.0 of the Anthropic Python SDK.

An upgrade solves it. Version 0.76.0 of the Anthropic Python SDK, released on 2026-01-13, began allowing a raw JSON schema to be passed to `messages.stream()`, the SDK's method for streaming a message. The same release added client support for binary request streaming. With at least 0.76.0 installed, Noor can hand the team's existing schema to `messages.stream()`.